If the value of `ANTHROPIC_API_KEY` contains a character that HTTP headers can't carry, such as a line break, Claude Code stops the request before sending it, and the key never reaches the API. The sign of this case is extra text after the usual error. Claude Code prints `Invalid API key · Fix external API key` and then a description, for example `Invalid X-Api-Key header value from ANTHROPIC_API_KEY: it contains a line break at character 41 (120 characters on 2 lines).`